**Q: One of my analysts built a really handy Claude plugin and keeps asking how to get it to her teammates. Does it have to go through a marketplace that I run as owner?**

It doesn't have to. Marketplaces are the way owners on Claude Team and Enterprise plans distribute plugins, but users have two routes of their own. Your analyst can share the plugin she built with specific colleagues or groups, or she can submit it to be published to the organization's library.

Both routes depend on your settings. Sharing and publishing are controlled in the "Policy" tab of Organization settings > Plugins & skills. If she submits the plugin for publication, the submission is reviewed on the "Requests" tab of that same page.